A release is planned for Friday, and Tomás, who leads a small tools team, has to decide whether a teammate's edit to their Claude Code plugin goes into it. The edit looks reasonable on reading. His worry is that it could make the plugin worse and that nobody would notice until people were already using it.

The claude.com changelog entry for `claude plugin eval` describes the command as made for this decision: it lets plugin developers tell whether a change made a plugin better or worse before they ship it. It can do so because it runs the plugin's eval suite (its set of evaluation cases) against Claude Code and returns results that are scored and reproducible, as JSON and an HTML report. Tomás asks his teammate to run `claude plugin eval` on the edited plugin, and he reads the scores before approving the release.